**Q: My plan is to save the Amplitude keys on the Claude's connectors tab in Claude Tag, then lock them down afterwards. Nothing goes live until I assign channels, right?**

That assumption is wrong for this tab. The first Amplitude credential added on **Claude's connectors** is on in every workspace and channel as soon as you save it, and a saved credential works with every HTTP method wherever the connector is on. Your key pair would be usable for writes and user deletion until you restricted it.

Add Amplitude to a new bundle instead, since a new bundle applies nowhere until you add places to it. Go to **Organization settings > Claude Tag > Bundles**, click **Add**, enter a name such as `Amplitude`, and click **Create**. Add the connector there, restrict it to `GET`, and add places last.